# Worked Example: From Conflicting Evidence to an Open Question

Suppose a user of the Brand Voice plugin (Tribe AI, for Claude Cowork) hands its guideline-generation skill a discovery report, the output of the plugin's discover-brand skill. The skill tells Claude to make that report the primary input, since the sources in it are already triaged and ranked, to extract its conflicts and gaps, and to supplement it with more analysis where needed.

Imagine the report shows four documents explicitly describing the brand as confident, but records a conflict over how formal proposals should be. Each part of the guidelines is scored by the method in `references/confidence-scoring.md`:

- **High:** 3+ corroborating sources, explicit guidance found
- **Medium:** 1-2 sources, or inferred from patterns
- **Low:** single source, inferred, or conflicting data

Four agreeing documents with explicit guidance fit the high level. The disagreement about proposals is conflicting data, which fits the low level.

If Claude cannot resolve that ambiguity, the skill has it raise an open question in this format:

```markdown
## Open Questions for Team Discussion

### High Priority (blocks guideline completion)
1. **[Question Title]**
   - What was found: [conflicting or incomplete info]
   - Agent recommendation: [suggested resolution with reasoning]
   - Need from you: [specific decision or confirmation needed]
```

The recommendation line is mandatory for every question, so the team is asked to "confirm or override" and is never left at a dead end.

Scores and questions both reappear in the summary that Claude is told to present: the total sections generated with a confidence breakdown, the strongest voice attribute, the most effective message, and the number of open questions, if any.